**Q: ap-processor skill, Anthropic Small Business plugin: where does the total go in an approval prompt?**

It goes ahead of the ask. The skill's Payment Run reference gives Claude the rule in bold: "State the total before the question, not after." Its reasoning is that the dollar amount is what the owner is actually deciding.

The made-up worked example in that reference shows the order. The approval request for an owner named Ray reads: "That's USD 22,140 out on Thursday, leaving USD 31,400 against an USD 18,900 payroll on the 15th. Send it?" The amount leaving the account comes first, and the short question "Send it?" comes last.